**When preinstalled Claude programs fail their startup check on an SSH host**

Claude can be installed on an SSH host and still fail its startup check. The path involved and the reason for the failure are in `ssh.log`, which is kept in the logs directory of the device running Claude Desktop. With those in hand, the administrator acts as the SSH user and runs the **Check the result** commands from the host install steps. Users on devices that have `sshHostProgramsPreinstalled` on meet this failure as the card `Ask your admin to check Claude’s installation on <host>`.